**Q: Downloading a Zoom Phone voicemail uses the same scope as reading its details, right?**

Yes. The granular scopes reference in the Zoom plugin (a partner-built Claude plugin in Anthropic's knowledge-work-plugins repository) maps each Zoom API endpoint to the OAuth scopes it accepts, and it assigns `phone:read:voicemail` to three Zoom Phone endpoints:

- "Get voicemail details"
- "Get user voicemail details from a call log"
- "Download a phone voicemail"

All three are also listed with the suffixed forms `phone:read:voicemail:admin` and `phone:read:voicemail:master`. The download endpoint has no scope name of its own in that reference. Note the singular `voicemail` in the resource part: the endpoints that list voicemails use a different scope, `phone:read:list_voicemails`.